Remembering an 8,192-byte cap on passwords, a developer at a wind-farm monitoring firm hard-codes that number into the upload form for every secret, including Google Cloud service account keys. A reviewer asks whether it's the right ceiling.

For those keys, it's too low. In the Claude Tag API (beta, Claude Enterprise organizations only), such a login is a `gcp_service_account_key` credential in a Claude Tag Bundle, and its secret goes in the `key` field of `auth`. `key` can be up to 65,536 bytes. That equals the limit on `private_key` for `oauth2_jwt_bearer` credentials and is the largest byte limit among the credential fields. The 8,192 figure belongs to `password` and to a header's `value`.

The form should accept `key` values up to 65,536 bytes and stop larger ones, which the API refuses with `400` and no error code.